Knowing what went wrong in a Claude API call usually tells you which error type and status code to expect.

| Problem | Error type | HTTP code |
| --- | --- | --- |
| Bad request format or parameters | `invalid_request_error` | 400 |
| Invalid or missing API key | `authentication_error` | 401 |
| Billing or payment problem | `billing_error` | 402 |
| Not allowed for this credential | `permission_error` | 403 |
| Unknown endpoint, or model not found or unavailable | `not_found_error` | 404 |
| Size limits exceeded | `request_too_large` | 413 |
| Too many requests, or monthly spend cap | `rate_limit_error` | 429 |
| Anthropic service issue | `api_error` | 500 |
| Temporary overload | `overloaded_error` | 529 |